**Q: A teammate handed me the Python support bot built from Anthropic's customer support agent guide. Which file do I open to change the Claude model or plug in real pricing?**

Open `config.py` for both. It holds the model name, the `TOOLS` list of tool definitions that get passed to Claude, and a stub implementation of the quote function. The model and stub look like this:

```python
import time

MODEL = "claude-opus-5-6"

def get_quote(make, model, year, mileage, driver_age):
    """Returns the premium per month in USD"""
    time.sleep(1)
    return 100
```

The stub is a placeholder for a real HTTP endpoint or database call. It simulates a delay of 1 second and returns a fixed premium of 100 USD per month, whatever vehicle or driver it receives. Real pricing goes in that function's body.